# KARP Inspector Lite: Questions and Answers

**I keep failing to find functions in my repo because I can't remember what they're called. Is there a plugin for Claude Desktop that searches by what the code does?**

KARP Inspector Lite is built for that problem. It is a plugin listed in the Claude marketplace, and it provides semantic codebase search for Claude Desktop. "Semantic" here refers to meaning: the plugin lets you find code by what it means, where a keyword-only search depends on the words that appear in the code. The listing puts it this way: "Find code by meaning, not just keywords." That matches your situation, in which you know what a function does but have lost track of its name.

**Let me guess, KARP Inspector Lite needs me to get an API key and work through a configuration process first?**

No, according to its Claude marketplace listing it needs neither of those. The listing for KARP Inspector Lite, the semantic codebase search plugin for Claude Desktop, describes its requirements in five words: "Zero API keys, zero setup." That statement covers both halves of your guess. You are not asked to supply any API key, and the listing says that no setup is required. Keep in mind whose statement this is, since the claim comes from the plugin's own entry in the Claude marketplace.

**My notes say KARP Inspector Lite comes with nine tools, one of them called grep_code. Have I got that right?**

Yes, your notes are correct on the count and on that name. KARP Inspector Lite, the plugin that adds semantic codebase search (finding code by meaning) to Claude Desktop, provides nine tools. In the order that its Claude marketplace listing gives them, they are `search_code`, `grep_code`, `file_outline`, `index_project`, `reindex_file`, `file_history`, `file_diff`, `project_stats` and `set_project`. Three of the names begin with `file_`, two end in `_code` and two end in `_project`. The remaining two are `reindex_file` and `project_stats`.